To recover from a partial failure, a developer at a ski-resort concierge app began writing code that compares a Claude workspace's current settings with the intended ones and builds a smaller request from the difference. The trigger was an Admin API workspace request, involving Enterprise Frontier Safeguards (beta) customer-owned storage, whose response said some changes might have been saved and others not.

The diffing code isn't needed. Read the response's message and do what it says; if it says to set `safeguards_storage` to `none` first, do that. Then send the same request again. Changes that were already saved aren't repeated, so resending the original request is the intended recovery.

Create requests have an exception. One that returns `workspace_created_incomplete` must not be resent, because the workspace already exists and a second create makes a second workspace.